**Lab notes: probing the credential boundary of a Claude Managed Agents sandbox**

These predictions concern a cloud session with an attached GitHub repository, an MCP server and a vaulted `environment_variable` credential named `NOTION_API_KEY` whose only allowed host is `api.notion.com`. A vault is the credential store of Managed Agents.

**Probe 1: print the variable from the `bash` tool.** The output is an opaque placeholder. The secret is not present in the sandbox, so neither agent-written code nor a prompt injection can read it.

**Probe 2: send the variable in a header to `api.notion.com`.** The placeholder is replaced with the real value at egress, as the request leaves. Substitution can cover headers and body.

**Probe 3: send it to a host outside the allowed list.** No substitution occurs.

**Probe 4: place it in the URL path.** The path is never substituted. This rules out path-secret endpoints such as Slack incoming webhooks. For Slack, call `chat.postMessage` with a bot token in `Authorization`.

**Probe 5: run `git push`.** A git proxy adds the `authorization_token` of the `github_repository` resource. It does the same for `git pull` and for GitHub REST calls on attached repositories.

**Probe 6: call an MCP tool.** An Anthropic-side proxy fetches the credential from the vault and adds it to the outbound request.

**Probe 7: allow a host that echoes request headers, then repeat probe 2 against it.** The secret comes back in the response. Responses reach the sandbox unredacted, so this probe defeats the boundary. Keep the allowed list to hosts you trust.